**Forwarded keys under `user` and `developer`**

`user` and `developer` behave differently on a self-hosted Claude Managed Agents server that forwards session metadata to other services in request headers or agent tokens. A `user` who sets one of the forwarded keys gets a `403` error. A `developer` can set those keys to any value. The receiving services might rely on what they are sent, so reserve `developer` for people you trust to choose the values and give `user` to everyone else.